Some tools on the Claude API, web fetch and web search among them, are executed by Anthropic instead of by the application that sends the request. An integration that uses them deals with a shared set of topics: domain filtering, eligibility for Zero Data Retention (ZDR), assistant turns that combine Anthropic-run calls with calls the application runs itself, resuming after `pause_turn`, and reading `server_tool_use` blocks. The name for tools of this kind is server tools.